**Q: Our company captures responses through OpenTelemetry, and we'd like Claude Code's session quality survey to show up again. I've heard there's an environment variable for that. True?**

That's correct. Claude Code 2.1.136 introduced the environment variable `CLAUDE_CODE_ENABLE_FEEDBACK_SURVEY_FOR_OTEL`, which re-enables the session quality survey. It is meant for enterprises in your position, namely those capturing the survey responses through OpenTelemetry, which is the "OTEL" at the end of the variable's name. Because 2.1.136 is the release that added the variable, check that your installations are on that version or a later one before you rely on it to bring the survey back.